**Full-viewer features of the hill-climb report tooling**

The full viewer, `build-report.mjs`, has three capabilities in the claude-api skill's `/claude-api hillclimb` eval loop that are specific to it:

```
build-report.mjs <flow> --check
build-report.mjs --index .claude/hillclimb/
```

The first command flags common trace-format mistakes without rendering. The second writes an `index.html` that links the reports of parallel flows. The third capability is rendering a run directory of a different shape through a small adapter handed to `render()`.